Results from real Binder Gauntlet design runs live in the `example-run/` and `evals/` folders, never on the skill's back-tests page, `backtests.md`, in the anthropics/life-sciences repository. That page covers public reference proteins alone, and its numbers are either confidence values from structure predictors or descriptors worked out from sequence and structure. By its own statement, no reference protein was assayed to produce it, so its figures do not measure binding, expression, stability or safety.